**In what order should I turn things down when reasoning and tool use dominate the bill?**

*Our eval scores have room to spare on the Claude API, so I can afford to give a little back.*

Eval headroom is the precondition, and you have it. Lower `effort` first. After that, check whether a newer model exists in the same tier. Only then drop a model tier, and when you do, re-sweep `effort`, meaning you test the effort settings again on the new model. This path is always a direct capability trade, unlike free wins such as prompt caching. Step down one notch at a time and run the eval after each step, reverting any change that saves money but gives back accuracy.